**Design note: three ARNs and two clients in a Bedrock finetuning script**

A Python script that finetunes Claude on Amazon Bedrock with `boto3`, built on the Claude Cookbook tutorial published August 19, 2024, handles three ARNs (AWS identifiers). Each one goes to a different argument.

- The AWS service role ARN is passed as `roleArn` when the job is created.
- The foundation-model ARN is passed as `baseModelIdentifier` and names the model to finetune. The tutorial is titled "Finetuning Claude 3 Haiku on Bedrock", but its code uses `arn:aws:bedrock:us-east-1::foundation-model/anthropic.claude-haiku-4-5-20251001-v1:0:200k`, so the title and the identifier do not match.
- The Provisioned Throughput ARN is passed as `modelId` at inference time. It is needed because the finetuned model must be hosted with Provisioned Throughput in Amazon Bedrock before it can be invoked.

The script also creates two clients. The `bedrock` client creates the training job and receives the first two ARNs:

```python
bedrock = boto3.client(service_name="bedrock")
bedrock.create_model_customization_job(
    customizationType="FINE_TUNING",
    jobName=job_name,
    customModelName=custom_model_name,
    roleArn=role,
    baseModelIdentifier=base_model_id,
    hyperParameters={"epochCount": "5", "batchSize": "4", "learningRateMultiplier": "1.0"},
    trainingDataConfig={"s3Uri": f"s3://{bucket_name}/{s3_path}"},
    outputDataConfig={"s3Uri": output_path},
)
```

The `bedrock-runtime` client sends prompts and receives the third. Here `body` is the request serialized as a JSON string:

```python
bedrock_runtime = boto3.client(service_name="bedrock-runtime")
response = bedrock_runtime.invoke_model(modelId=provisioned_throughput_arn, body=body)
text = json.loads(response["body"].read().decode("utf-8"))["content"][0]["text"]
```

Distinct variable names (`role`, `base_model_id`, `provisioned_throughput_arn`) make it easy to see that the invocation targets the Provisioned Throughput ARN rather than the base model's ARN or `custom_model_name`.